To find out which value a self-hosted Claude Managed Agents server is using and what supplied it, read what the server logged when it started. An entry such as `server.addr=0.0.0.0:8400 (file)` gives the key, the value, and the origin, in this case the settings file. Seeing `***` means that the value is a secret and has been masked. This startup log covers the settings you configured and most of the defaults.